Anneke teaches a programming course and hosts each student's Claude agent inside an environment that is already isolated. She wants the agent's own command isolation on top of that, one layer inside another, and is running into compatibility trouble.

The Python Agent SDK includes a setting aimed at nesting. In `SandboxSettings`, `enableWeakerNestedSandbox` enables a weaker nested sandbox for compatibility. It is a `bool` that defaults to `False`, so nothing is weakened unless she opts in:

```python
from claude_agent_sdk import ClaudeAgentOptions

options = ClaudeAgentOptions(
    sandbox={
        "enabled": True,
        "enableWeakerNestedSandbox": True,
    }
)
```

The name states the trade: the sandbox she gets is the weaker one. Before turning it on, Anneke should check the basics, because the sandbox depends on platform support and on Linux also needs tools like `bubblewrap` and `socat`.